OpenID Connect (OIDC) is the protocol behind Sign in with Claude (beta), which uses Claude Platform OAuth. Each sign-in runs as an OIDC authorization code flow with Proof Key for Code Exchange (PKCE), and Anthropic acts as the OpenID provider. The developer registers a single OAuth app and gets its client ID. That one registration serves both the developer's connector and the developer's product.